**One bucket for sealed and unsealed EFS data**

A single Google Cloud Storage bucket can hold both a workspace's Sealed Safety Data and its unsealed Transcripts and Safety Cases, which your team is able to read. Where the Claude Console's Data retention page offers the second choice, select the same bucket again under **Safety Case and Transcript storage**. Customers of Claude Models on Google Cloud (Anthropic managed) must fill it in or the save fails; if it's missing from their page, they should reach their Anthropic account team before saving. Both settings belong to Enterprise Frontier Safeguards (EFS), in beta.